One Claude API request can trigger many rounds of work on the server when it offers tools like web search or code execution, because the API runs them in its own sampling loop. The number of rounds is bounded by an iteration limit. If the limit arrives first, the client gets a response for a turn that is still in progress and has to make a further request to continue it. Such a response is recognizable by `stop_reason: "pause_turn"`.